Grace connected an MCP server to Claude Code that pauses during a tool call to ask her questions, such as which environment to target. She wants an alert when a question appears, and she wants a script to look at her answer before the server receives it.

A request of this kind is an elicitation, and Claude Code has two hook events for it. Hooks are handlers that execute automatically at specific points in the lifecycle. `Elicitation` fires when an MCP server requests user input during a tool call. `ElicitationResult` fires after the user responds to an MCP elicitation, before the response is sent back to the server.

Grace registers her alert script on `Elicitation` and her inspection script on `ElicitationResult`. As command hooks, both read JSON context about the event from stdin.